**What happens if I describe a gap to regulatory-legal's `/policy-redraft` but my policy library is empty and I never said which policy I mean?**

Claude is told to stop and ask you for the text. The `/policy-redraft` skill, in the regulatory-legal plugin of Anthropic's claude-for-legal repository, marks up an existing policy, so it needs the current wording to work from. When the policy library is empty and the gap doesn't name a specific policy, the skill's prompt to the user is:

"I need the current policy text to redraft. Paste the text of the affected policy, or point me at the file."

Both conditions have to hold for this fallback: an empty library and a gap with no named policy.